**Q: We won an industry ranking based on a survey. I've heard we have to say who issued it and whether we paid anything. True?**

True, and there is more to disclose. The SEC compliance checklist in Anthropic's Claude for Financial Advisors plugin (rules as of July 2026) requires three disclosures for a third-party rating: its date and period, the identity of the rating provider, and whether compensation was paid in connection with obtaining or using it. The adviser must also have a reasonable basis to believe the survey methodology was fair. The checklist defines fair as structured to make it equally easy to give favorable and unfavorable responses.